**Why the MCP Inspector prints a URL at startup**

A local server that is able to start processes on a developer's computer needs access control, and the Node backend of the MCP (Model Context Protocol) Inspector web client is such a server. For that reason all of its `/api/*` routes are checked against a value that belongs to each launch. The launcher embeds the value in the address it prints, and that address is the one to open, in preference to a remembered `localhost:6274`. The value is known as the session token.